**`attachmentCreate` and typed links in Linear**

`attachmentCreate` links an external URL, such as a PR, a doc or a ticket, to a Linear issue. Because `url` is unique per issue, creating the same one twice updates the attachment. `attachmentLinkURL` is a shorthand for it. Typed links include `attachmentLinkGitHubPR`, `attachmentLinkGitLabMR`, `attachmentLinkSlack` and `attachmentLinkZendesk`. Lookups use `attachment(id)` or `attachmentsForURL(url)`. The linear-api skill reference in Anthropic's claude-tag-plugins repository lists these Linear GraphQL API operations.

```graphql
attachmentCreate(input: {issueId, title, subtitle, url, iconUrl, metadata})
attachmentLinkURL(issueId, url, title)
attachmentLinkGitHubPR(issueId, url)
```